A front-end developer is building a back-office screen for a Wix app that store staff will use daily. He wants it to look polished, and he has to find the right Wix programming calls to feed it data.

Two parts of the Wix plugin for Claude apply. The plugin includes what its listing calls deep knowledge of the Wix Design System (WDS), a component library, for building polished admin interfaces. It also includes reference-driven API discovery for Wix SDKs (software development kits), meaning that APIs are found by consulting reference material.

In practice he asks Claude for the screen, for example with the listing's own prompt "Create a dashboard page for managing customer orders". The WDS knowledge bears on the interface, and the API discovery bears on which SDK calls to use.